**Constructing `AnthropicClient`**

`new AnthropicClient` can take its settings from more than one place in the Anthropic C# SDK for the Claude API. With an empty constructor call it is configured from `ANTHROPIC_API_KEY`, `ANTHROPIC_AUTH_TOKEN` and `ANTHROPIC_BASE_URL`:

```csharp
using Anthropic;

AnthropicClient client = new();
```

With an object initializer it is configured manually through properties:

```csharp
using Anthropic;

AnthropicClient client = new() { ApiKey = "my-anthropic-api-key" };
```

Mixing environment variables and properties on the same client is supported too.